The class-booking tool was added for the whole gym chain this morning, and the front-desk manager who volunteered to try it asks what she has to do before opening a chat.

She has to sign in. The tool is an MCP server reached through an MCP tunnel in Claude Enterprise, running on Docker Compose. An Owner already added it as a custom connector under **Organization settings > Connectors**, but the test is done by a member of the organization. The manager opens her own connector settings in claude.ai, finds the connector, and clicks **Connect** to sign in. After that, she asks Claude to use one of the connector's tools.

If the engineer watching the log of `mcp-proxy`, the tunnel stack's proxy, sees a `401` status before she has signed in, that is normal.